A business student writing a report on AI in finance wants an example of a mid-sized firm that serves large investors and has put an AI assistant in front of its whole staff. Chronograph fits that description. It is a portfolio monitoring and analytics platform for institutional private equity investors, and it is the subject of one of Anthropic's customer case studies. According to that case study, Chronograph supports more than $4 trillion in client capital and serves a majority of the largest General Partners and Limited Partners globally. Anthropic lists the company as a medium-sized financial services business in North America. It has 150+ employees, and the Anthropic product it uses is Claude Enterprise. The student can cite these figures as the case study's claims about the company.